An open-source contributor is building a feature for the Anthropic C# SDK that closely resembles several existing ones. She has her own ideas about naming and serialization and wonders how much freedom she has.

The style notes in the CLAUDE.md guide of anthropics/anthropic-sdk-csharp say new siblings follow the existing shape:

- Aggregators get a `CollectAsync` extension like `SseAggregatorExtensions`.
- Passthroughs for Microsoft.Extensions.AI (MEAI) use `AdditionalProperties[nameof(Tool.X)]`.
- Per-content options use `anthropic:`-prefixed keys, like `WithCacheControl`.
- MEAI values go through `AIJsonUtilities.DefaultOptions.GetTypeInfo(...)` rather than reflection-based serialization.

She should find the closest existing example before writing her own, because the guide notes that "How do we already do this elsewhere?" is usually the first review question.